Some custom OpenTelemetry collectors for Claude for M365 get a chosen subset of content categories instead of the whole unfiltered audit trail. This happens when the collector was delivered by an administrator-managed settings document, which determines the categories that are sent and leaves the rest out. The settings document delivered by Claude for Government is one example.